**Q: Who makes the Contact Manager for GoHighLevel plugin for Claude? Is it one of Anthropic's own?**

No, it comes from MakeBox AI. Contact Manager for GoHighLevel is a plugin listed in the Claude marketplace, and its listing names MakeBox AI as the maker. The listing also shows a developer tier, which for this plugin is Verified. That label has a specific meaning in the marketplace: Verified plugins come from developers whose identity Anthropic has verified. So Anthropic's role, as the label describes it, is that it has checked who the developer is, while the plugin itself is made by MakeBox AI.